A developer on a video game studio's tools team keeps level-design briefs as project files in Claude Enterprise. The studio has added its own encryption key, and he wonders which key protects the search index that lets designers find an old brief or conversation.

The answer depends on timing. Under customer-managed encryption keys (CMEK) on Claude Enterprise, any chat or project file that is added or updated after the key takes effect gets indexed for search under the studio's key. The key can need up to a day after being added to take effect.

Older material is different: content indexed before the key took effect remains under Anthropic's key until it is updated or deleted, and revoking the studio's key doesn't lock it. When he updates an older brief after the key is in effect, that file is indexed under the studio's key.